After two weeks of prospecting, the owner of a small translation agency has dozens of possible clients scattered across notes. He needs to sort them into groups, send each a planned series of messages, and get them into the system where his agency tracks its customers. He asks whether one tool inside Claude could handle all three jobs.

According to its listing in the Claude marketplace, the Hunter plugin does more than find and verify professional email addresses. The listing says it can "organize leads and lists, run outreach sequences, and push to your CRM -- directly in Claude." Leads are his possible clients, an outreach sequence is his series of messages, and a CRM (customer relationship management system) is his customer-tracking tool. Those three functions match his three jobs in order.

He can install Hunter from its page at claude.com/marketplace/plugins/hunter, which also links to the plugin's source.